**Adapting a Claude Code cloud-provider workflow to another GitHub identity**

If you didn't create your own GitHub App, Anthropic's cloud-provider example workflows for the Claude Code GitHub Action need editing, since they are written for a custom app. Someone who installed the official Claude GitHub App removes two things: the `github_token` input on `anthropics/claude-code-action@v1` and the step named "Generate GitHub App token". Someone who wants no app at all removes the same step but keeps the input and points it at GitHub's automatic `GITHUB_TOKEN`:

```yaml
github_token: ${{ secrets.GITHUB_TOKEN }}
```

Commits made with the automatic token don't start your CI workflows.